How is an agent created without `bash` in Claude Managed Agents? The built-in toolset can stay attached, with only that tool excluded. In the creation request (beta header `managed-agents-2026-04-01`), find the `tools` entry of type `agent_toolset_20260401` and add an object to its `configs` array whose `name` is `bash` and whose `enabled` is `false`. The body below does so and also turns off the two web tools.

```json
{
  "name": "Docs Editor",
  "model": "claude-opus-5-6",
  "tools": [
    {
      "type": "agent_toolset_20260401",
      "default_config": { "enabled": true, "permission_policy": { "type": "auto" } },
      "configs": [
        { "name": "bash", "enabled": false },
        { "name": "web_fetch", "enabled": false },
        { "name": "web_search", "enabled": false }
      ]
    }
  ]
}
```